# Briefing: Where Each Setting Comes From in the Zoom Video SDK Linux Bot

The Video SDK Linux session-join example in the partner-built Zoom plugin (anthropics/knowledge-work-plugins) takes four values from whoever launches it and fixes the rest in `main.cpp`.

**Supplied at launch.** The usage line is `<session_name> <user_name> <jwt_token> [session_password]`. The first three are required: when `argc < 4`, the bot shows that usage and returns 1. The password falls back to `""`. These values go into `ZoomVideoSDKSessionContext`, the structure that describes the session to join:

```cpp
session_context.sessionName = sessionName;
session_context.sessionPassword = sessionPassword;
session_context.userName = userName;
session_context.token = jwtToken;
session_context.sessionIdleTimeoutMins = 40;
session_context.autoLoadMutliStream = true;
```

The `token` field carries the JWT. The final two lines are hard-coded: an idle timeout of 40 minutes, and a flag whose name is spelled `autoLoadMutliStream`, with "Mutli".

**Fixed in code at startup.** `ZoomVideoSDKInitParams`, the structure passed to `initialize()`, takes nothing from the command line:

```cpp
init_params.domain = "https://zoom.us";
init_params.enableLog = true;
init_params.logFilePrefix = "bot";
init_params.videoRawDataMemoryMode = ZoomVideoSDKRawDataMemoryModeHeap;
init_params.shareRawDataMemoryMode = ZoomVideoSDKRawDataMemoryModeHeap;
init_params.audioRawDataMemoryMode = ZoomVideoSDKRawDataMemoryModeHeap;
init_params.enableIndirectRawdata = false;
```

Logging is switched on, with `bot` as the log file prefix. Video, share and audio raw data all use the heap memory mode, and indirect raw data is disabled. Changing the domain, the log prefix or the idle timeout therefore means editing `main.cpp` and rebuilding, while a different session, user name, token or password needs only different arguments.